**How often does Lazy AI get a feature right on the first try?**

Anthropic's case study on Lazy AI gives a 73% success rate for first-attempt feature implementation. Lazy AI is a platform on which users build web applications through conversational prompts, and it reached that rate after integrating Claude 3.5 Sonnet for coding tasks. According to the case study, the 73% first-attempt rate lets users realize their ideas faster and with fewer iterations. The number describes results on Lazy AI's own platform as reported in that case study.